**Changing which keys scroll the Claude Code conversation**

If the default shortcuts for moving through a conversation don't suit your keyboard, or you want a key that scrolls by a full page, you can set that up in Claude Code's fullscreen rendering (research preview). Some half-page and full-page movements exist but start out unbound, and the shortcuts that do have default keys can be reassigned. All of these belong to the group of rebindable actions called scroll actions, which includes `scroll:bottom`.